**Q: Didn't Claude Code 0.2.30 move API keys into the system keychain on every platform?**

Only on Mac. Claude Code 0.2.30 began storing API keys in the macOS Keychain, and the changelog marked that change as Mac-only: "(Mac-only) API keys are now stored in macOS Keychain". The entry made no such change for other operating systems.

That release also added an ANSI color theme for better terminal compatibility. The Mac-only label was attached to the Keychain item alone and not to the color theme.